The IT administrator of a dental group is creating a Slack app so staff can ask an assistant questions, and he needs to know which permissions to tick and which secrets to copy. He is following the Slack × Claude Managed Agents bridge in Anthropic's claude-quickstarts repository.

On the app's OAuth & Permissions page, under Bot Token Scopes, he adds `app_mentions:read` and `chat:write`, plus `im:history` if direct messages should work. He then clicks Install to Workspace and copies the `xoxb-…` token into `SLACK_BOT_TOKEN`. That bot token is the one `chat.postMessage` uses, and it exists only after a scope is added and the app is installed. From the Basic Information page he copies the Signing Secret into `SLACK_SIGNING_SECRET`. Both values go in `.env`. The scopes grant permission only; delivery of mentions also requires Event Subscriptions.